Marisol builds an MCP server that includes user-interface resources for MCP Apps. Testing it in Claude Code, she types @ and notices those interface resources are missing from the suggestions. She wonders whether her server has broken.

Nothing is wrong with it. Claude Code 2.1.281 changed MCP resource lists to skip MCP Apps UI resources. Two places are affected: the resource list tool and the @-mention suggestions. The resources are only left out of these listings, and reading one by its URI still works. To confirm that her server is serving a UI resource correctly, Marisol can have it read by URI, because on version 2.1.281 its absence from the lists is the expected result.